Reorganization, as prescribed by `/claude-api hillclimb` for structural failures, changes how the tuned artifact of a Claude-powered app is arranged so that the model gets to content already present. Typical moves are consolidating duplicated facts into one table, splitting a monolith file, and fixing the routing. It takes the place of another content round, because adding more of the unreached content leaves the cause of those eval failures untouched.